Claude Fable 5.2, Claude Fable 5.1 and Claude Fable 5 are Covered Models, and by default they require data retention. Claude Code does not decide whether an organization or workspace with Zero Data Retention (ZDR) can use them. That question is governed by the Covered Models policies, which matters for organizations running Claude Code with ZDR on Claude for Enterprise.